**I typed an API key into the configuration window of Claude Desktop on third-party (3P) on an old version. Do I have to re-enter it to get it encrypted?**

No, updating takes care of it. Claude Desktop 4.4212.0 or later encrypts a key that an earlier version saved, at the next launch where secure storage is available.

Keys saved in the in-app configuration window live in the `configLibrary/` files. From 4.4212.0 they are encrypted with the operating system's secure storage where the app can use it: Keychain on macOS, DPAPI on Windows, and GNOME Keyring or KWallet on Linux. An encrypted key can be decrypted only through the secure storage of the OS user account that saved it, so a copy of those files alone can't be decrypted elsewhere.